# Two HTTP 409 errors compared: `ip_allowlist_busy` and `ip_allowlist_version_mismatch`

Replace IP Allowlist, POST `/v1/organizations/ip_allowlist`, is the endpoint in the Claude API's beta organization API that overwrites an organization's IP allowlist. Two of its errors carry HTTP status 409. In both cases nothing from the request is saved, but the causes and remedies differ.

| | `ip_allowlist_busy` | `ip_allowlist_version_mismatch` |
|---|---|---|
| HTTP status | 409 | 409 |
| Cause | Other changes to the organization were in progress | The list has changed since `ip_ranges_version` was read |
| Saved | Nothing | Nothing |
| Fix | Repeat the request | Read the list again |
| Type of `details` | `BetaIPAllowlistBusyErrorDetails` | `BetaIPAllowlistVersionMismatchErrorDetails` |

The busy error concerns activity on the organization at the moment of the write, and its remedy is to send the request again. The mismatch error concerns the allowlist itself: the caller's `ip_ranges_version` was read before a later change, so the remedy is a new read of the list.

Each error comes with a `details` object, and for these two it holds a single field, `error_code`, which repeats the code. The busy error's `details`:

```json
{"error_code": "ip_allowlist_busy"}
```

The mismatch error's `details`:

```json
{"error_code": "ip_allowlist_version_mismatch"}
```

A third error from the same endpoint, `ip_allowlist_changes_disabled`, has an equally small `details` object, of type `BetaIPAllowlistChangesDisabledErrorDetails`, containing only `error_code`.